Custom labels of a platform's own choosing can be attached to a Claude API user profile when it is created through the beta `POST /v1/user_profiles` call. The limits are 16 keys per profile, 64 characters per key and 512 characters per value. An empty string is not a valid value, and neither is a number, because values have to be strings with content. These free-form pairs are sent in the optional `metadata` parameter.

```json
{ "metadata": { "seats": "12" } }
```